The answer `not_applicable` marks an upload outside the set of file kinds that Anthropic reads Microsoft Purview sensitivity labels from. That set, in the beta file checks of Claude Enterprise Inference hooks, is Word, Excel, PowerPoint and PDF; images and text files fall outside it. When `sensitivity_labels.type` in a file frame has this value, labels tell the AI security server nothing. A person can also cause it, for example by putting a labeled file in a ZIP file. Base the allow or deny verdict on the frame's other fields, and on the content if it is sent.